Pine Labs Payments Assistant, a plugin that links Claude to a Pine Labs merchant account, can track settlements. It checks a settlement's status, reports the amounts, and shows which transactions make up a given payout. There are two ways to run the lookup: by UTR, an identifier that settlements can be searched on, or across a date range.